**Long Claude Code session, and I want to skip between the messages I wrote instead of scrolling past all of Claude's output. Vim user, so I'm hoping for something familiar.**

Open the transcript viewer with `Ctrl+O`, then use the braces. `{` jumps to the previous user prompt and `}` jumps to the next one, much like vim's paragraph motion. While you're in the viewer, `?` toggles a help panel of keyboard shortcuts.

Both the brace jumps and the `?` panel require fullscreen rendering, so they aren't available in the classic renderer. Running `/tui` with no argument tells you which renderer your session is using.